**Q: We've got a Go service pulling org analytics from Anthropic already, and now the team wants skills and artifacts added to the report too. What are the calls and types for those two?**

Both sit under `client.Organization.Analytics` in the Anthropic Go SDK (anthropic-sdk-go). Skill activity comes from `Skills.List`, which takes `anthropic.OrganizationAnalyticsSkillListParams`, requests GET /v1/organizations/analytics/skills, and yields pages of `anthropic.AnalyticsSkillActivity`. Artifact activity comes from `Artifacts.List`, which takes `anthropic.OrganizationAnalyticsArtifactListParams`, requests GET /v1/organizations/analytics/artifacts, and yields pages of `anthropic.AnalyticsArtifactActivity`. Each method's first argument is a `context.Context`, and each returns a `*pagination.PageCursor[...]` plus an `error`.

```go
// skillQuery: anthropic.OrganizationAnalyticsSkillListParams
skills, err := client.Organization.Analytics.Skills.List(ctx, skillQuery)
if err != nil {
	return err
}

// artifactQuery: anthropic.OrganizationAnalyticsArtifactListParams
artifacts, err := client.Organization.Analytics.Artifacts.List(ctx, artifactQuery)
```